**Q: Honestly, our whole Claude model × effort grid would cost pocket change to run. What's left to gain from a staircase walk?**

Mostly rigor. A staircase walk visits about (tiers + effort notches) cells instead of all (tiers × effort notches), and on a cheap eval that difference is few dollars. One measured program's complete grid came to roughly $20 all-in. What the walk still gives you is discipline you can pre-register: the quality floor is fixed before results arrive, and the path through the grid starts at the top-left cell and moves monotonically. If someone asks you to justify the method on an inexpensive eval, argue from that structure and don't promise meaningful savings on the eval bill.